**Troubleshooting: a Claude Enterprise member's access doesn't match the custom role**

These entries apply to Claude Enterprise organizations that use role-based permissions, where custom roles grant features and connectors to groups of members.

**The role grants a feature, but the member can't use it.**
Check the organization-level setting. For settings managed by role-based access control (RBAC), the feature must be on for the organization and on in the role. One without the other gives no access.

**The role grants Claude Code, but the member is still blocked.**
If the organization is on a dual-seat Enterprise plan, which has Chat seats and Chat + Claude Code seats, look at the member's seat. Custom roles don't override seat-level restrictions, so a member on a Chat-only seat can't reach Claude Code whatever the role says.

**The member has a Chat + Claude Code seat but no chat access.**
The seat name and the role capability are different things. "Chat + Claude Code" is a seat type on legacy dual-seat plans. The "chat" capability belongs to custom roles and controls chat access for any member whose role is set to "Custom", on any plan. When the member's custom role doesn't grant chat, the member has no chat access, regardless of seat type.

**A connector can't be governed by a role.**
Connector permissions cover only connectors that an Owner or Primary Owner has added under Organization settings > Connectors and connected with admin credentials. Ask an Owner or Primary Owner to do both.

**A role's connector grant gives less than expected.**
Review the organization-wide tool policy under Organization settings > Connectors. That policy is the outer limit: a role grant can narrow access within it and cannot widen access past it.